**Decision guide: whether to use Tier 3 (Kubernetes) of the Agent SDK hosting cookbook**

Tier 3 of the Claude Agent SDK hosting cookbook lives in anthropics/claude-cookbooks under `claude_agent_sdk/hosting/kubernetes`. It runs the agent on a Kubernetes cluster, gives every session its own isolated pod, and applies network-level controls so that agent pods can reach only the Anthropic API. Three questions help decide whether it fits.

*Does the agent need to run on your own cluster?* The guide is written for teams that need the agent on their own Kubernetes cluster, and it names three reasons: regulated environments, an existing platform and custom networking. If you just want a hosted agent without running infrastructure, the guide advises using Anthropic's managed option instead.

*Do you have the tools to try it locally?* The local setup requires the following:

- kind, which provides a local Kubernetes cluster in Docker
- kubectl, for applying manifests and inspecting the cluster
- docker, for building the container images
- `openssl`, for generating the TLS certificate of the egress proxy, the component through which agent pods reach the Anthropic API
- `ANTHROPIC_API_KEY`, set as an environment variable

*How will callers be identified?* The gateway, the service that receives requests and routes them to pods, identifies each calling tenant by a bearer token. As shipped, the map from tokens to tenants is a static string of the form `token:tenant,token:tenant`, stored in the `gateway-tenants` secret. A team that wants the tenant derived from a real credential swaps the `authenticate()` stub in `gateway/main.py` for its identity provider (IdP).